Every morning Luis, a freelance bookkeeper, retypes the same paragraph to an AI model about his clients, his report format, and his preferred tone. He does it even when he only wants a synonym.

The fix that Claude Academy's AI Capabilities and Limitations course recommends is standing context: a project, saved instructions, or uploaded reference docs. An AI model responds only to what is currently in its context window, the fixed-size workspace that it attends to, and standing context lets Luis stop re-explaining himself. The course also suggests going through a list of one's tasks and marking which need standing context to be worth running and which work fine cold, meaning with no context supplied. Luis marks monthly client reports as needing it and synonym lookups as fine cold. If his tool has project or memory features, he sets one up for the reports.